A pull request for a ski-resort reservations agent claims a better system prompt, citing the two test runs that were used to pick it. Ask for fresh runs before merging, since small evaluation sets are noisy.

Anthropic saw this twice on tau2-bench retail on September 6, 2026, using the Claude API skill's `hillclimb` command, which tests one configuration change per round. With Claude Sonnet 5 at `low` effort, an edit about looking up orders after login scored 79.8% on two runs, then 74.3% on three fresh ones. In a second search that started from Claude Sonnet 5 at default effort, an accuracy edit scored 79.8%, then 73.7%, and was reverted. Identical runs of a starting configuration differed by as many as 5 tasks in 57.

Measure the spread of unchanged runs first, then confirm any winner on new runs, as `hillclimb` does at the end.